The **HIPAA compliance** card in the Claude Console is where a Claude Platform on AWS organization turns on HIPAA readiness. Three prerequisites apply:

- The organization has an active private offer for Claude Platform on AWS. The card can take a day or more to appear after the offer is accepted.
- The organization has no Zero Data Retention (ZDR) arrangement. One that has ZDR sets up a separate organization in another AWS account, which needs its own active private offer.
- The person enabling it signs in with the Admin role.

Enabling is permanent.